**I'm designing my own Bluetooth device for the Claude desktop app. I assume I have to fork the claude-desktop-buddy firmware and start from there?**

No, a fork isn't required. Makers building their own BLE (Bluetooth Low Energy) device for the Claude desktop apps don't need any of the code in the anthropics/claude-desktop-buddy repository. The desk pet firmware there is an example.

The file to read is `REFERENCE.md` in that repository, which documents the wire protocol, meaning the format that the app and the device use to communicate. It covers three things: the Nordic UART Service UUIDs, the JSON schemas, and the folder push transport.